Kwame prints the result of `await runner` as his support agent's answer. Now and then, on long tickets, the customer sees a summary of the conversation instead of a reply.

His code uses the Anthropic TypeScript SDK's tool runner with the `compact-2026-09-04` beta, and it calls `runner.compactBeforeNextTurn()` to replace long histories with a summary. Sometimes that call lands on the last turn of the run. The runner then compacts and stops. If a summary comes back, the compaction response is the last message the runner receives, so both `await runner` and `runner.done()` resolve to it.

Kwame can recognize that message by its `stop_reason` of `'compaction'` and keep the reply while iterating:

```ts
let reply;
for await (const message of runner) {
  if (message.stop_reason !== 'compaction') reply = message;
  if (message.usage.input_tokens > 100_000) runner.compactBeforeNextTurn();
}
```